**I looped over my streaming Claude tool runner in TypeScript expecting events, but the items aren't events. What am I getting?**

Each item is a whole message stream. A runner created with `client.beta.messages.toolRunner({ ..., stream: true })` from `@anthropic-ai/sdk` (beta) yields one stream per iteration, so reading it takes two nested loops. The outer loop walks the runner's iterations, and the inner loop walks the events of one iteration.

```typescript
for await (const messageStream of runner) {
  for await (const event of messageStream) {
    // handle stream events for this turn
  }
  const message = await messageStream.finalMessage();
}
```

Once the inner loop ends, `messageStream.finalMessage()` resolves to the completed message for that turn, which is where you read `message.content` and `message.stop_reason`.